**Q: Claude only handles one remote MCP server at a time, doesn't it? I assumed I'd have to disconnect my project tracker before hooking up the code repository.**

No swap is needed. Claude can be connected to several remote MCP (Model Context Protocol) servers at the same time, so an internet-hosted server for your project management tool and another for your code repository can both stay connected. Each server is added as its own Custom Connector, the link between Claude and a remote MCP server. In Claude Desktop or Claude in the browser, open Settings, click "Connectors", click "Add", select "Add custom connector", enter the server's complete https:// URL, and click "Add". Repeat for the next server, verifying each one's authenticity before you connect.